**Avoiding repeat explanations of a brand to Claude**

Explaining the same branding approach for every new design request becomes unnecessary when the expertise is applied automatically. The way to get there, after the brand materials have been refined, is to create a reusable Skill. Setup has two steps: talk with Claude about building a skill around the branding approach, and then add the style guidelines and reference documents to that skill.